Four bandmates share a group chat. Their bassist, Owen, added his Claude Code assistant to it, but when the drummer tags a name and it lights up in the chat, nothing answers.

The cause lies in the group's entry in `~/.claude/channels/imessage/access.json`, the config file of the iMessage plugin for Claude Code from anthropics/claude-plugins-official:

```jsonc
"requireMention": true,
```

With this setting, which is the default, the assistant responds only when a message matches `mentionPatterns`, a list of regexes. iMessage has no structured @mentions. The highlighted name is presentational styling, and nothing in the Messages database marks it as a mention, so regex is the only trigger. Owen can set patterns:

```
/imessage:access set mentionPatterns '["^claude\\b", "@assistant"]'
```

Alternatively, adding the group with the `--no-mention` flag makes the plugin process every message in it.